Two fields at the very top of the file identify the financial ratio skill in Anthropic's claude-cookbooks GitHub repository. One summarizes its job:

```yaml
description: This skill calculates key financial ratios and metrics from financial statement data for investment analysis
```

The other, which comes first, supplies its identifier:

```yaml
name: analyzing-financial-statements
```

Together they make up the whole frontmatter (the header block before the main text) of the SKILL.md for analyzing-financial-statements, a custom skill for Claude.